**Q: Where does the business-unit breakdown in the S&P Global earnings preview come from?**

The `earnings-preview-single` skill, in the partner-built S&P Global plugin within Anthropic's `anthropics/financial-services` repository, has Claude collect segment data in Phase 5 by calling `get_segments_from_identifiers` with `segment_type="business"`, `period_type="quarterly"` and `num_periods=8`. Claude immediately writes the response to `/tmp/earnings-preview/segments.csv`, which has five columns: ticker, period, segment_name, revenue and source. The last column records the function call behind each row. These are sample rows from the skill:

```
ticker,period,segment_name,revenue,source
D,Q3 2024,Contracted Energy,260000000,get_segments_from_identifiers(identifier='D',segment_type='business',period_type='quarterly')
D,Q3 2025,Contracted Energy,297000000,get_segments_from_identifiers(identifier='D',segment_type='business',period_type='quarterly')
```